Two squads at a podcast-transcript company disagree in a design review. One says that declined requests on Bedrock can come from Claude Opus 5.6, and the other says that its table has Claude Mythos 5 instead. Both are reading correctly, because there are two Bedrock platforms.

The behavior in question is the classifier refusal: a safety check declines a request, and the Messages API returns HTTP 200 with `stop_reason` set to `refusal`. The model lists differ like this:

| Listed only for | Models |
| --- | --- |
| Amazon Bedrock (bedrock-runtime) | Claude Fable 5.2, Claude Mythos 5.2, Claude Opus 5.6, Claude Sonnet 5.6 |
| Amazon Bedrock | Claude Mythos 5 |

Seven models appear on both: Claude Fable 5.1, Claude Mythos 5.1, Claude Fable 5, Claude Opus 5.5, Claude Opus 5, Claude Sonnet 5.5 and Claude Haiku 5.5. The design should name which Bedrock platform each squad calls and keep a separate list for each.